**What is Copilot Money, and can I use it with Claude?**

Copilot Money is a personal finance app for tracking spending, budgets, investments, and net worth in one place. It has a listing in the Claude marketplace at claude.com/marketplace/plugins/copilot-money, where it appears under the tagline "Your money, organized." The listing offers a connector, which is an integration that lets Claude pull answers from a Copilot Money account, and an "Add to Claude" button for setting it up. So yes, it works with Claude through that connector.